**Using Resumable Messages: do I lose the retry discount?**

*I'm about to turn on `resumption` and I currently redeem fallback credit tokens after refusals. Can both stay?*

The token flow can't stay on those requests, but the discount remains available. A Claude Messages API request that turns on `resumption` (Resumable Messages) can't send `fallback_credit_token`. Its refusals also return `null` in both `fallback_credit_token` and `fallback_has_prefill_claim`, so a handler that looks in `stop_details` finds no token to redeem and no signal to continue a partial answer.

For resumable requests, retry on another model with the resumption token, which gives the same credit. Fallback credit itself, in beta under `fallback-credit-2026-07-01`, is for requests without `resumption` where you write the retry and want to avoid paying to cache the conversation twice.